SciSpace is read-only, according to its Claude marketplace listing. The plugin searches its own public index of papers and does not access the user's files or accounts. No sign-in is needed to use it. The listing also states that every result links back to the original paper, so the user can verify what SciSpace returned in Claude.